Kwame manages a very large territory. His teammate's weekly report ends with a tally of accounts where nothing happened, but his own report has no such line, and he wonders if it was cut off. The omission is deliberate in the watchlist skill of the partner-built Common Room plugin (anthropics/knowledge-work-plugins). The report normally closes with "No change: [N] accounts, [N] champions". The skill tells Claude to omit that line when any query hit the 50-row cap, because the count can't be worked out then. Each query fetches at most the top 50 rows. When more match, the skill says how many were left out and offers to narrow the watchlist, either to one segment or to only the accounts the seller owns. If Kwame narrows it enough that no query hits the cap, the line is included.